**Claude keeps answering messages in our channel even when nobody tagged it. Where's the switch for that?**

Look for **How Claude participates** on the channel's Configure page. In Claude Tag, the Slack version of Claude, that setting controls automatic replies, meaning whether Claude responds in the channel without being @-mentioned. Open the page with the **Configure** link in the footer of any Claude reply in that channel, or send `@Claude !configure` and follow the link Claude posts. The same setting is the one to use if you want the opposite and would like Claude to reply without a mention. Changing it here requires signing in to your Claude organization on claude.ai, and an admin may have made the page read-only for members.